**Getting a spend limit card from a `429` or `400`**

Some LLM gateways report a spend limit with `429` or `400`, codes that can produce a general error or an unrelated card in Claude Desktop. Starting with version 20.24353.0, such a response can lead to **Stopped by a limit** in the Claude tab and **Spend limit reached** in the Code tab. For that to happen, the error message must say "budget exceeded" and the error's `type` must be `budget_exceeded`.